A developer building a bundled server for a translation agency needs two things: a path to her script that works wherever the bundle lands, and a way to pass in the folder each translator picks at install time. She also wonders whether the variable name will gain a prefix.

In an MCPB manifest (MCPB being a local MCP server packaged with its runtime), `server.mcp_config` holds the literal `command`, `args` and `env` to spawn:

```json
"mcp_config": {
  "command": "node",
  "args": ["${__dirname}/server/index.js"],
  "env": {
    "ROOT_DIR": "${user_config.rootDir}"
  }
}
```

`${__dirname}` gives bundle-relative paths, and `${user_config.<key>}` substitutes install-time config. The `build-mcpb` skill in Anthropic's mcp-server-dev plugin stresses that there is no auto-prefix: the names the server reads are exactly those written in `env`, so her code reads `process.env.ROOT_DIR`.